**Entry format of `MCP_INSPECTOR_ALLOWED_HOSTS`**

`MCP_INSPECTOR_ALLOWED_HOSTS`, the MCP Inspector web backend's comma-separated list of extra hostnames accepted in the `Host` header, has specific rules for its entries. An entry that starts with `.`, such as `.example.com`, admits that domain and its subdomains. The port is not compared when a `Host` value is checked. An entry containing a scheme, port, path, wildcard, or whitespace is dropped with a warning.

```bash
MCP_INSPECTOR_ALLOWED_HOSTS=.example.com mcp-inspector --web
```